Claude Opus 4.1 launched on August 5, 2025 as an incremental update to Claude Opus 4, bringing enhanced capabilities and performance improvements. It has a restriction on two request parameters, `temperature` and `top_p`. A request to Claude Opus 4.1 can specify either of them, but it cannot specify both.